One month separated the notice from the shutdown for two older prompt-building tools on Claude Platform. Anthropic announced on July 17, 2026 that access would end on August 17, 2026, and that the affected endpoints would respond with an error once removed. Those endpoints were `/v1/experimental/templatize_prompt`, `/v1/experimental/improve_prompt`, and `/v1/experimental/generate_prompt`, known as the experimental prompt tools APIs. They were retired along with the Claude Console's legacy Workbench at platform.claude.com/workbench.